Two colleagues share one sandbox setup that hides a token file behind a stand-in value. It works on his Linux workstation, but on her Mac the file simply can't be read, and they also want to know what network setting the scheme depends on.

In Anthropic Sandbox Runtime (srt), `mode: "mask"` in the `credentials` option puts a sentinel in place of a secret and has the proxy swap the real value back in on outgoing requests. Files are masked on Linux only; macOS denies a masked file instead, which explains what she sees.

Masking also requires `network.tlsTerminate`, so that the real value only leaves over a verified TLS connection. The one way around that requirement is `credentials.allowPlaintextInject`, which opts out of it.